# Glossary for testing Claude API cost changes

**Free win.** A cost lever that lowers the bill without lowering output quality: prompt caching, input-token hygiene, loop hygiene, output-token hygiene and batch processing. When no eval covers the path it touches, a free win can still be applied, measured on cost only and labelled that way. A person comparing a handful of real answers before and after can gate it.

**Tradeoff.** A lever that gives up intelligence for cost, such as effort, budgets or model choice. A spot-check never clears one. Without an eval it remains an unapplied proposal.

**Savings rank.** The shortlist of levers ordered by expected savings. It decides which levers are included and where eval money goes, and it has no say over sequence.

**Application order.** Free wins first, effort and budgets second, model last. Every lever gets a separate diff, which keeps reverts clean and ties each measured effect to one change.

**Cutover bar.** The published standard for switching production: around fifty cases and five or more trials per configuration. A single lever may be decided on a smaller project eval, provided trials are repeated until the result stands clear of noise. One case flipping is never grounds to keep or revert.

**Shadow-run.** Running the winning configuration against live traffic before cutover, after keep-or-revert has been settled locally on eval evidence. Production spend roughly doubles for its duration, so it needs an approval separate from the measurement budget. The eval keeps running after cutover.

**`data_refreshed_at`.** The value that must cover both compared periods before `/analytics/cost` can be used for today's dollars, which no legacy usage or cost report contains. For a same-day comparison of tokens, a Console organization can read `usage_report/messages` with hourly buckets on both sides.